**Is it true that in a Zoom meeting only the host can freely drop into whichever breakout room they like?**

Yes, going by the breakout rooms reference in the meeting-sdk skill of the partner-built Zoom plugin (anthropics/knowledge-work-plugins). Its permissions table has a row for "Join any room", and the host has that permission without qualification. Co-hosts have it with a condition attached: "Co-hosts can only join rooms assigned by host." Regular participants are marked as lacking the permission, which means they cannot join any room at will.